**Finding a message's role in Go after the v2 upgrade (Claude API)**

Reading a `MessageParam` in v2 of Anthropic's Go SDK, which uses API version `2026-10-21`, means testing which role field is non-nil:

```go
if message.OfUser != nil {
	blocks = message.OfUser.Content
}
```

Constants such as `anthropic.MessageParamRoleUser` can't be used, because v2 removed `MessageParamRole` and `BetaMessageParamRole` together with their constants. When you need the role as text, call `message.GetRole()`. Its result is a pointer to a `string`, and it is `nil` for a message with no field set.